**Our company has teams on AWS, Google Cloud and Microsoft. Can they all use Claude Haiku 5.5, and is the model string identical everywhere?**

All three groups are covered. Claude Haiku 5.5 is offered on seven platforms, and only the two Amazon Bedrock options use a different ID:

| Platform | Model ID |
| :-- | :-- |
| Claude API | `claude-haiku-5-5` |
| Claude Platform on AWS | `claude-haiku-5-5` |
| Amazon Bedrock | `anthropic.claude-haiku-5-5` |
| Amazon Bedrock (bedrock-runtime) | `global.anthropic.claude-haiku-5-5` |
| Microsoft Foundry | `claude-haiku-5-5` |
| Claude Models on Google Cloud (Google managed) | `claude-haiku-5-5` |
| Claude Models on Google Cloud (Anthropic managed) | `claude-haiku-5-5` |

AWS users therefore have three routes, Google Cloud users have two, and Microsoft users have Microsoft Foundry.